**`preferredDisplayMode` on an MCP App view**

`preferredDisplayMode` is a field that an MCP server sets in `_meta.ui` of a view's `ui://` resource. A view is one rendered instance of an MCP App's UI in Claude on the web or in Claude Desktop. The value `fullscreen` asks Claude to open the view in the side panel, next to the conversation, without a click. The move is not guaranteed. The view stays in the conversation in cases such as these: the panel shows something else, the user closed that connector's view earlier in the same conversation, the panel can't open, or the view doesn't support `fullscreen`.

```json
{ "_meta": { "ui": { "preferredDisplayMode": "fullscreen" } } }
```